**I only changed the paths on a Claude Tag Bundle credential and never saw `ccr_agent_proxy_credential_updated`. Is that a bug?**

That's expected. A paths change shows up in the Activity Feed as `ccr_agent_proxy_rule_updated`, with the credential's `id` in `injected_credential_id`. The event you were waiting for, `ccr_agent_proxy_credential_updated`, covers changes to the name, the hosts, or `auth`, and it keeps the `id` in `credential_id`.

Hosts belong to both lists: the rule event fires for hosts or paths, so editing a credential's hosts records the credential event and the rule event together. The Claude Tag API is a beta available only to Claude Enterprise organizations.